Priya leads security at a regional bank. Fake messages reach her staff through several channels, impostors pose as the bank, and the company has started running AI agents that could be tricked too. She wants to know whether one product is meant to cover employees, agents, and the company's name together.

Doppel is built for that scope, according to its listing on Claude Marketplace. Doppel is a social engineering defense platform powered by Claude. Social engineering means attacks that work by deception, such as phishing messages or impersonation. The listing describes Doppel as "the agentic platform for Social Engineering Defense," and names three things it protects: people, AI agents, and brands. It also names three threats: multi-channel phishing, impersonation, and fraud. Priya can match her concerns against those lists, with her staff under people, her agents under AI agents, and the bank's name under brands.